During a hackathon, an organizer wants to watch how fast participants are burning through Claude Code tokens, rather than only the running total. He has just connected Claude Code telemetry to Prometheus.

Kashyap Coimbatore Murali's Claude Code ROI guide provides a PromQL query for the rate of token consumption over time. It applies `rate` to the token counter with a `[5m]` window:

```promql
# Rate of token consumption over time (requires multiple data points)
rate(claude_code_token_usage_tokens_total[5m])
{type="input"} 2.5
{type="output"} 6.2
{type="cacheRead"} 261.5
```

The values shown are the guide's sample output, broken out by token type. The guide attaches a condition: the query requires multiple data points. Since the organizer has only just started collecting, he needs to let more than one data point arrive before relying on the result.